Users who belong to more than one Claude organization can normally decline Claude Desktop's **Switch and restart** prompt by choosing **Not now**. An Enterprise Admin Console administrator can take that option away, so the prompt can't be dismissed when it shows at the next app start or sign-in. The change doesn't reach browsers. To make it, the administrator opens **Organization settings > Desktop 3P > Connection**, looks under **Desktop sign-in**, and turns on **Require this organization in Claude Desktop**.